Whether you use dynamic client registration or your own OAuth client decides how many tunnel URLs a Claude Enterprise MCP tunnel connector needs. Your own client needs one, the token URL on the authorization server route's tunnel hostname, such as `https://auth.abc123.tunnel.anthropic.com/oauth/token`, and the registration field has to stay empty. Dynamic registration needs a second `https://` URL of the same kind, such as `https://auth.abc123.tunnel.anthropic.com/oauth/register`. These go in **Token endpoint** and **Registration endpoint (optional)** under **Tunnel OAuth configuration**.